A developer moving a dental office's reminder system from TypeScript to C# copied the pattern for refusing tool calls. In TypeScript, `runner.pushMessages(...)` with a `tool_result` for every call kept Claude from rescheduling an appointment. The C# version uses `runner.PushMessages(...)`, and appointments get rescheduled even after the receptionist refuses.

The names match, but the behavior doesn't. In the Claude API SDK tool runner (beta), the TypeScript and PHP `pushMessages` take-over, where the app answers calls in place of the runner, stops the function once every call has a result. The C# `runner.PushMessages(...)` does not prevent the function from running. In C#, the check belongs inside the tool's `Run` method: ask for the receptionist's decision there and, on a refusal, return a "user declined" result instead of rescheduling. Writing a manual agentic loop is the other option, and it is the recommended one for human-in-the-loop approval.